Dmitri keeps a hand-written changelog of the credential containers his team uses for its agents, and people keep forgetting to fill it in after edits. He wants an automatic record of which containers were touched.

Those containers are vaults, the workspace-scoped stores on Claude Platform that hold credentials agents use for external tools. The Claude Compliance API activity feed records a `platform_vault_updated` activity when a vault's settings are updated on the API platform, with `vault_id` identifying the vault.

```
GET /v1/compliance/activities?activity_types[]=platform_vault_updated
```

The activity may include `updated_fields`, an optional array with the names of the settings in the update, such as "display_name" or "metadata". It does not record their values. Dmitri's script can therefore log that a vault's display name was part of an update, but the new name itself has to come from somewhere else.